**A colleague asked me, "Can I put our donor list into Claude?" Does Claude Academy deal with that question anywhere?**

It does, in those very words. "Check your AI use policy with Claude," an example in the Claude for nonprofits collection, opens with the question "Can I put our donor list into Claude?" The person asking is a development associate who has thank-you letters to write and takes care with donor information. What matters in the example is the timing: she raises the question before connecting any tools and before sharing the list. Send your colleague that example, since it models checking the organization's AI use policy first.